To check an incoming Zoom webhook's signature, a server computes the expected value and compares it with the `x-zm-signature` header. The expected value is `v0=` followed by a hex HMAC-SHA256 digest, keyed by the webhook secret, of this message:

```javascript
const message = `v0:${req.headers['x-zm-request-timestamp']}:${JSON.stringify(req.body)}`;
```

The message uses the timestamp from the `x-zm-request-timestamp` header and the request body passed through `JSON.stringify`. The partner-built Zoom plugin in Anthropic's knowledge-work-plugins repository implements this check in a function named `verifyWebhookSignature` in its webhook example.